Four Zoom products, Team Chat, Zoom Phone, Contact Center and Virtual Agent, each have their own build command in Claude's Zoom plugin. Web or mobile wrapper integrations for Virtual Agent go through `/build-zoom-virtual-agent`. App, web or native integrations for Contact Center use `/build-zoom-contact-center-app`. Work around Smart Embed, APIs and events for Zoom Phone belongs to `/build-zoom-phone-integration`. User or chatbot integrations for Team Chat are built with `/build-zoom-team-chat-app`.